Section 8 (Notification) is a one-sentence clause in the Claude for Financial Advisors Individual Contributor License Agreement v2.2. In it, the contributor agrees to notify Anthropic, PBC of any facts or circumstances they become aware of that would make their representations in the agreement inaccurate in any respect. Among the representations made earlier in the agreement are that the contributor is legally entitled to grant the license and that each Contribution, meaning a work they submit, is their original creation.